**Code review: the final cells of a Managed Agents fraud-review notebook**

*Context:* a Python notebook adapted from the Claude Cookbook example that pairs Claude Managed Agents with MongoDB Atlas. The draft prints decision counts, archives the agent and exits.

**Comment 1: assert the outcome.** Printed counts let a wrong result pass unnoticed. The cookbook version follows its read-back with asserts that fail loudly. In this code, `decisions` and `audits` hold the current run's records, `coll` is the `transactions` collection, and `overrides` lists escalations where the human disagreed with the agent.

```python
decided_lanes = {coll.find_one({"transaction_id": d["transaction_id"]})["lane"] for d in decisions}
assert decided_lanes == {"clean_approve", "clear_reject", "high_value", "ring", "structuring"}
assert len(decisions) == len(PENDING)
assert sum(1 for a in audits if a["event_type"] == "escalated_to_human") >= 1
if AUTO_APPROVE:
    assert overrides
```

These lines require a decision in each of the five lanes (case categories), one decision per transaction in `PENDING`, and at least one human escalation. When `AUTO_APPROVE` replaces the reviewer with a stand-in, the seeded override on `txn-review-struct` must also appear.

**Comment 2: reconsider archiving the agent.** An agent can be reused across runs, so archiving it is optional. Archiving is also permanent. If this notebook will run again with the same agent, drop that step.

**Comment 3: add the missing cleanup.** The draft leaves the session, the environment and the database connection open. Archive the first two through the SDK's `beta` namespace, then close MongoDB:

```python
client.beta.sessions.archive(session.id)
client.beta.environments.archive(environment.id)
mongo.close()
```

Place this cell last, because the asserts query MongoDB through the connection that `mongo.close()` ends.